**Q: My `claude agents` list has gotten long. Are there shortcuts to search it or skip between sections, and can I change the keys?**

Yes to both, starting with Claude Code v2.1.288. That release added `Ctrl+F` to agent view for finding sessions by name. It also added `Alt+↑` and `Alt+↓` for jumping between group headers, which are the headings that session rows sit under, such as Needs input, Working, and Completed.

If the default keys don't suit you, the find shortcut and the header-jump shortcuts can be rebound, and so can `Ctrl+R`. Agent view, the screen for dispatching and monitoring background sessions, is in research preview, so its keyboard shortcuts may change and older Claude Code versions may lack these.